Charging usage back to individual people works for some keys and not others in a Claude Console organization. Requests through a key linked to a user or service account are attributed to that identity by the beta Usage and Cost Analytics API; these are personal keys and service account keys. Requests through a legacy workspace key have nobody linked, and the key appears as the `actor`. Either way, the key's ID can be read from `api_key_id`.